A student building a video study room for a class project has all the calls he needs but isn't sure which comes first. He has been asking for the camera-and-microphone object as soon as the page loads.

The Session Join Pattern example in the Zoom plugin (a partner-built Claude plugin in Anthropic's knowledge-work-plugins repository) gives six ordered steps for the web Zoom Video SDK: create the client, initialize it, join, get the media stream, set up event listeners, and read the current user. The example flags the fourth step in capitals: the stream is fetched "ONLY AFTER JOIN!" The student needs to move that call below the join.

```javascript
client = ZoomVideo.createClient();                                          // 1
await client.init(config.language, config.dependentAssets, config.options); // 2
await client.join(topic, signature, userName, password);                    // 3
stream = client.getMediaStream();                                           // 4
setupEventListeners();                                                      // 5
const currentUser = client.getCurrentUserInfo();                            // 6
```

Here `config` holds the initialization settings, and `setupEventListeners()` is the example's own function that registers the `client.on(...)` handlers.